A print shop keeps a master set of paper prices that five estimating agents consult. The developer's safeguard so far is a nightly backup, in case one agent spoils the prices for the rest.

Claude Managed Agents (beta) offers a direct guard. Keep the prices in a memory store and attach it to each self-hosted session with `access: "read_only"`. The worker, which syncs stores for the sandbox, never uploads anything from that store's directory, so those sessions cannot alter the master copy.

The local copy has weaker protection. The `write` and `edit` tools refuse to change it, but `bash`, and any custom tool or MCP server served from the sandbox, can still modify the files. An agent could then quote from its own altered prices. To close that gap, disable `bash` for the agent and give it no custom tools or MCP servers that write to the sandbox's filesystem.